Priya has just left a salaried job to tutor piano students on her own. She has her income and expense totals and wants to see, step by step, how a rough federal estimate gets built from them.

Anthropic's small-business plugin includes the tax-season-organizer skill, whose gotchas file lays out the method in order:

1. Net profit is gross revenue minus expenses.
2. Self-employment (SE) tax is net profit × 92.35% × 15.3%.
3. Half of the SE tax is deductible, so adjusted net is net profit minus that half.
4. The federal tax estimate is adjusted net × the bracket rate. The file's made-up worked example uses 22%.
5. The total is SE tax plus the federal tax estimate.

The order matters because the bracket rate applies only after the SE tax deduction. The plugin's README says that outputs should be reviewed by Priya and, where appropriate, a qualified professional.